**An outdated rule can live outside the system prompt**

A line written for Claude Fable 5.1 or Claude Opus 5.5 may sit in a skill, an agent file, a memory file, a note or the harness text just as easily as in the system prompt. Anyone moving to Claude Fable 5.2 reads all six places. Each practice meant for an earlier model then gets one of two treatments: deletion, or a test on the new model. System prompt edits belong in new conversations only, because resuming a stored conversation after changing `system` can fail Claude Fable 5.2's prefix check with a 400 error. This review is the second migration step.